Priya leads a small team that has been asked to connect the company's internal portal to ONLYOFFICE. Her developers already work with Claude, and she wants to know whether ready-made help exists for the vendor's toolkits before anyone starts from a blank page.

The Claude marketplace lists a plugin called ONLYOFFICE Developer Tools. It provides agent skills for building integrations with ONLYOFFICE developer SDKs and tools, which is the kind of work her team faces. The listing at claude.com/marketplace/plugins/onlyoffice-developer-tools has an "Add to Claude" link that opens in a new tab.

To confirm what she would be getting, Priya checks the plugin's README, because the listing says the README names the skills that ONLYOFFICE Developer Tools currently ships.